**`USAGE_LIMIT_ERROR_PREFIXES` and its siblings**

`USAGE_LIMIT_ERROR_PREFIXES` is one of several rate-limit message prefix buckets exported by the Claude Agent SDK for TypeScript. Version 0.3.211 added it and its sibling exports with the `@alpha` tag. The buckets serve to classify rate-limit messages, so that an application does not need a hand-mirrored list of prefixes in its own code.